**Is there a trash bin or restore window when I delete a plugin with the Claude Enterprise Plugins API?**

There isn't. `DELETE /v1/organizations/plugins/{plugin_id}` permanently removes the plugin, every version it holds and their files, the same as an administrator's delete in claude.ai. It cannot be undone, and you cannot delete one version on its own. The call needs an Enterprise Admin API key with the `write:plugins` scope. In the Python SDK:

```python
import anthropic

client = anthropic.Anthropic()

deleted_plugin = client.organization.plugins.delete("plugin_01Hq3vX8kZcN2mB7pR4tY9wL")
print(f"plugin_id: {deleted_plugin.plugin_id}")
```

The response has `type: "plugin_deleted"` plus `plugin_id` and `id`. If you might want an organization-owned plugin back, withhold it through its installation settings instead.